A startup's team writes most of its systems code in Rust and is moving off PostgreSQL, where it relied on an add-on it now misses. The lead asks which languages are possible and whether the old add-on can come along. In the VillageSQL Skills plugin, the `vsql-extension-builder` skill builds extensions for VillageSQL (MySQL with extensions) in either of two languages: C++, which is the default, and Rust. Her team's preferred language is therefore supported, though it is not the default choice. On the second question, the plugin's marketplace listing says the skill is commonly used to port PostgreSQL extensions to MySQL, and a dedicated porting guide exists for that purpose.